**What to unset to get claude.ai features back in Claude Code**

A claude.ai login is the first requirement for recovering the Claude Code features that an LLM gateway configuration blocks, where the gateway is a proxy your organization runs in front of the model provider. Removing only the gateway credential then brings back voice dictation. Removing `ANTHROPIC_BASE_URL` as well is needed for pairing a live session with your account, the feature called Remote Control. One exception applies: neither feature is available under company sign-in, where a company account is used to sign in to the gateway.